Delegation from a frontier Claude orchestrator to lower-cost workers won in just two situations that Anthropic measured: routine work with a long cost tail, and work larger than one context window. It fits poorly when the work is one dependent chain, or sits within a single context and has no long cost tail. There, the orchestrator's model alone at lower effort came out ahead in every case measured on earlier models, namely the harder BrowseComp set and DeepWideSearch.